**Q: My understanding is that the examples folder in the Zoom plugin's rest-api skill shows how to chain calls together, but I shouldn't treat it as the last word on path names. Have I got that right?**

Yes. The Scheduler reference in the partner-built Zoom plugin for Claude (`references/scheduler.md`, in anthropics/knowledge-work-plugins) draws exactly that line. It says the reference file itself is meant for endpoint discovery and inventory, while the skill's `examples/` folder, written in the file as `../examples/`, is for orchestration patterns and is not the canonical source of path names. When you need the exact path of a Zoom Scheduler operation, such as `/scheduler/events/{eventId}`, take it from the reference file, whose methods and paths are generated from the official Zoom API Hub `paths` object.